Transcripts of sessions running on people's own machines became available to compliance teams in a beta that Anthropic announced on August 11, 2026. The sessions covered are those of two products, Cowork and Claude Code, and the beta is for Enterprise organizations. An organization retrieves these transcripts through Anthropic's Compliance API.